**Question:** A reviewer flagged `max_tokens=16000` in my compaction-enabled chat code as wasteful, since our answers are two paragraphs at most. Should I cut it to a few hundred?

**Answer:** Keep it high. On a Messages API request that carries the `compact_20260112` edit for threshold compaction (beta, header `compact-2026-01-12`), `max_tokens` does a second job: it also caps the summary that replaces the older conversation. A limit sized for two paragraphs would apply to that summary too, and the summary of a long conversation needs room. Anthropic's Python examples use 16000, and a comment can explain it to the next reviewer:

```python
response = client.beta.messages.create(
    betas=["compact-2026-01-12"],
    model="claude-opus-5-6",
    # Also caps the summary, so leave room for a long one
    max_tokens=16000,
    messages=messages,
    context_management={"edits": [{"type": "compact_20260112"}]},
)
```